**After a restart, how do I tell which tool calls are already finished?**

*My Python worker for Claude Managed Agents (beta) came back up and prompted a user about a call that had completed an hour earlier.*

Look in the session's events for the result that matches each call. The event type and its ID field depend on the kind of tool. An `agent.custom_tool_use` ends with `user.custom_tool_result`, a built-in `agent.tool_use` with `agent.tool_result`, and an `agent.mcp_tool_use` with `agent.mcp_tool_result`. Anthropic's reference custom tool loop (Python 3.11+, `anthropic` 2.19.0+) records all three in a `states` dict keyed by call ID:

```python
match event.type:
    case "user.custom_tool_result":
        states[event.custom_tool_use_id] = "closed"
    case "agent.tool_result":
        states[event.tool_use_id] = "closed"
    case "agent.mcp_tool_result":
        states[event.mcp_tool_use_id] = "closed"
```

A call marked `"closed"` gets no approval prompt and is not run again.